While reviewing emails in a contract dispute, an in-house attorney notices facts that look like fraud, although the complaint alleges only breach. He wonders whether his proof table should get a fraud section, and how to handle the defenses in the answer.

Two civil-mode guardrails in the `/claim-chart` skill, from the Litigation Counsel plugin in Anthropic's claude-for-legal repository, cover these points. The first is "Pleaded counts only": Claude is told to chart what is actually pleaded and not to add a count the complaint doesn't allege just because the facts might support it, since that is a different analysis. The second concerns affirmative defenses. When mapping them, the skill says to note whether the burden is on the defendant, as it is for most, or whether raising the defense shifts a burden to the plaintiff.